An engineering manager's team releases features faster than ever with AI help, yet she can no longer say which releases work well for users. Anthropic's customer Q&A with Pendo describes this problem: as teams ship faster with AI, the gap between what's deployed and what's understood grows. The Q&A says that Novus, Pendo's product that detects and fixes usability issues in customer applications, exists to close that gap automatically. A user links their codebase on GitHub and installs a Novus snippet that detects clicks and records session replays, and Novus then surfaces insights continuously. Novus runs on Claude Managed Agents. With Claude handling the infrastructure, reasoning and tool routing, the Q&A says, Pendo's team can focus on what it knows best: turning real user behavior into better products.